Round after round, a developer improving a Claude-based walking tour narrator appends notes to a diary file. The diary now contradicts itself, and the tour company's director can't tell where things currently stand.

Hillclimb evals for the Claude API keep this account in `summary.narrative`, an optional string in `state.json` (hillclimb state schema v2), the file from which the renderer builds `report.html`. It holds a running executive summary in markdown, authored by the model. The text is rewritten after every round, so it reflects the latest state of the work and doesn't accumulate like a log. It is finalized as a 4-part summary.

The director can read the narrative at any point for the current picture, knowing that the wording will change after the next round. If the developer wants earlier versions for reference, he needs to save them before they are rewritten.